Private channels on the MCP Contributor Discord are an exception, since the Model Context Protocol (MCP) project keeps channels public by default. Access is restricted to designated maintainers and Community Moderators. They exist for three purposes only: security incidents (CVEs and protocol vulnerabilities), people and Code of Conduct matters, and coordination that needs an immediate or focused response from a limited audience. Separately, some maintainer decision channels are read-only.